# Worked Example: The `meeting-notes` Plugin, File by File

The smallest template offered by the create-cowork-plugin skill (part of the cowork-plugin-management plugin in Anthropic's knowledge-work-plugins repository) is a sample called `meeting-notes`. It has a single skill and no other components, so three files make up the whole plugin:

```
meeting-notes/
├── .claude-plugin/
│   └── plugin.json
├── skills/
│   └── meeting-notes/
│       └── SKILL.md
└── README.md
```

## The manifest

`plugin.json` holds a name, a version, a description and an `author` object with its own `name` field:

```json
{
  "name": "meeting-notes",
  "version": "0.1.0",
  "description": "Generate structured meeting notes from transcripts",
  "author": {
    "name": "User"
  }
}
```

## The skill

`SKILL.md` begins with YAML frontmatter, a block of fields between two `---` lines. The `description` says when the skill applies and quotes phrases that a user might say:

```yaml
---
name: meeting-notes
description: >
  Generate structured meeting notes from a transcript. Use when the user asks
  to "summarize this meeting", "create meeting notes", "extract action items
  from this transcript", or provides a meeting transcript file.
---
```

The Markdown body under the frontmatter carries the instructions. Claude is told to read the transcript file that the user provided and to produce notes in five sections:

1. **Attendees**, listing all participants mentioned.
2. **Summary**, an overview of 2-3 sentences.
3. **Key Decisions**, written as a numbered list.
4. **Action Items**, a table whose columns are Owner, Task and Due Date.
5. **Open Questions**, covering anything unresolved.

The last instruction sets the destination: the notes are written to a new file that takes the transcript's name with `-notes` appended.